**`CronScheduler` in the Claude Agent SDK email-agent demo**

`CronScheduler`, a TypeScript class in `ccsdk/cron-scheduler.ts`, runs time-based listeners using `node-cron`. For each `{ listenerId, cron }` entry it looks the listener up in the `ListenersManager` and schedules it only if it exists and listens for `"scheduled_time"`:

```typescript
const listener = listenersManager.getListener(schedule.listenerId);

if (listener && listener.config.event === "scheduled_time") {
  this.scheduleListener(schedule, listenersManager);
}
```

Every run calls `manager.checkEvent("scheduled_time", { timestamp: new Date(), cron: schedule.cron })`. `stopJob(listenerId)` ends a single scheduled job, and `stopAll()` ends all of them.